"The meeting summary never reached me," a project manager tells the IT help desk at an architecture firm. Dana, on duty, needs to know whether the notes went out at all before she starts digging through mail filters.

The Claude API's compliance activity feed records this step. After a meeting, a `meeting_notes_distributed` activity (the `MeetingNotesDistributed` object) shows that the Claude Meetings assistant's notes were distributed, or that they could not be. Dana lists these records with a type filter:

```
GET /v1/compliance/activities?activity_types[]=meeting_notes_distributed
```

Because the activity covers unsuccessful cases too, the existence of a record does not prove that anything was sent. The `outcome` field says whether the notes were sent, and it has four values: `sent`, `not_sent`, `failed` and `unspecified`. Only a record with `outcome` set to `sent` tells Dana that the notes went out.